**What's the right way to render Managed Agents streaming text without ending up with a duplicated or incomplete message?**

Use the accumulate-and-reconcile pattern for live previews, the incremental text a Claude Managed Agents stream sends when you opt in with `event_deltas[]`. Treat the preview as a scratch buffer keyed by `(event_id, index)`:

1. On `event_start`, create an empty entry for the announced `id`.
2. On each `event_delta`, append `delta.content.text` to the entry for `(event_id, delta.index)` and render the running text.
3. When the buffered `agent.message` arrives, match it by `id`, throw away the accumulated preview, and render the message's own content in its place.

Step 3 is a replacement, which prevents duplication. It also repairs gaps, since the server may shed deltas under load while the buffered message still arrives complete.